Farid has relied on a screen reader for his whole career as a site reliability engineer. There is no day on which he wants spinners or box drawings from Claude Code. He keeps a note reminding himself to add a flag at launch, and he would rather make the choice once and be done.

The Claude Code settings file is the place for that. Screen reader mode gives plain, sequential text with labels and cues, and it becomes permanent when the `axScreenReader` key is added to `~/.claude/settings.json`:

```json
{
  "axScreenReader": true
}
```

This works with Claude Code version 2.1.181 or later. By comparison, `claude --ax-screen-reader` lasts for one session, and `CLAUDE_AX_SCREEN_READER=1` applies to the sessions in a terminal.